An engineer at a small robotics firm is building an agent, and he wants it to have recent research in view when it answers his team's questions. Sometimes a colleague knows the exact term to look up, and sometimes only the general idea.

alphaXiv, listed in the Claude marketplace, addresses this need. According to its listing, it provides fast retrieval tools across the millions of papers in the arXiv corpus, and those tools cover two kinds of search. Keyword search looks for the words themselves, while embedding search looks for text that is similar in meaning. The listing states the purpose directly: "Give your agent context on the latest research papers."

The engineer can add alphaXiv from its marketplace page with the "Add to Claude" link.